Changing request fields while resuming a stopped reply is risky on a message thread (beta) in the Anthropic Ruby SDK: the API can reject the resume, including when its user profile, workspace or MCP servers differ. A resume carries over the stopped call's params and `extra_headers`, but neither `fallback_credit_token` nor other `request_options`. When an override is needed, params are swapped one by one, while `extra_headers` is swapped in full. Assigning `runner.params` a value it already holds replaces nothing. Either hand the new value to the resuming call or, ahead of `thread.tool_runner` when a runner resumes, set it through `thread.update`.